**Decision guide: does the Novu plugin cover a given notification task?**

A developer who builds notifications with Novu can check a task against the description of the Novu plugin, which is listed in the Claude marketplace (claude.com/marketplace/plugins/novu). The plugin is a set of skills, and its stated purpose is building multi-channel notifications with Novu. The questions below match common needs to what the listing says the skills cover.

*Does the workflow need to be written in code?* The plugin includes skills for defining workflows in code with `@novu/framework`.

*Is the workflow still being planned?* Designing notification workflows is the first item in the plugin's description.

*Do the steps need content?* Authoring Dashboard step content is one of the listed skill areas.

*Is it time to send something?* Triggering notifications is covered.

*Does the work concern recipients?* The skills extend to managing subscribers and preferences.

*Should the project have an in-app Inbox?* Adding Novu's in-app Inbox is among the tasks that the plugin addresses.

*Is a Novu managed agent involved?* The plugin has skills for connecting such an agent to a channel.

A yes to any of these seven questions means that the task falls within the scope described in the Novu plugin's Claude marketplace listing.